**Q: I'm writing the sample MCP weather server in C#. What does the alerts tool send back if a state has nothing going on? An error? An empty string?**

Neither. In the C# weather server from the Model Context Protocol (MCP) "Build an MCP server" tutorial (docs version 2026-07-28), the `GetAlerts` tool answers with a plain sentence. It requests the active alerts for the state from the National Weather Service API, reads the `features` array from the root of the JSON response, and checks whether that array has any entries:

```csharp
var jsonElement = jsonDocument.RootElement;
var alerts = jsonElement.GetProperty("features").EnumerateArray();

if (!alerts.Any())
{
    return "No active alerts for this state.";
}
```

An empty `features` array therefore yields the normal result "No active alerts for this state." and no exception is thrown for that case.